Finishing within the time limit or using the post-session hook is the advice in Claude Code's changelog for users of the self-hosted runner. The reason is a change in 2.1.333 that affects some Linux hosts: background programs launched by a hook are ended too if that hook goes past its time limit. The hook this applies to is `SessionEnd`.